**My understanding is that someone on our team still signs off before anything from Claude for Manufacturing goes out the door. Correct?**

Correct. Anthropic built the skills in Claude for Manufacturing to end with a user's review, so the person responsible can review and approve work before it reaches a customer or supplier. An estimator checks a quote and releases it. A quality engineer verifies a fix for the corrective action report. To make that review practical, Claude can link figures and claims back to the underlying data and documents, which lets the reviewer see what a number or statement in the draft rests on.